A student who has just installed the law-student plugin from Anthropic's claude-for-legal repository, or who says "set up" or "get started", is in the situation that one skill was written for. That skill also serves to probe connectors again later. Its argument hint shows `--redo` and `--check-integrations` as optional flags, and it runs with this command:

```
/law-student:cold-start-interview
```